Preventing an unwanted behavior with a custom hook does not have to involve editing a `hooks.json` file. The alternative is a simple markdown configuration file that defines which patterns to watch for. This approach comes from the hookify plugin, which Anthropic publishes in the GitHub repository anthropics/claude-plugins-official to make such hooks easy to create.